# Questions About Review in Claude Science

**What does the Reviewer do?**
It has Claude check work that Claude itself produced. The Reviewer belongs to Claude Science, the scientific research tools available in Claude chat on the web, desktop, and mobile once turned on.

**I asked Claude a question about my experiment, but it hasn't run anything yet. Is it time to use the Reviewer?**
Not yet. The Reviewer is for use after Claude has run code with Claude Science. Let the analysis run first, then review it.

**Do I have to start each review myself?**
No. Two routes exist for having Claude check its work after it runs code. One is to start the Reviewer yourself from the activity panel of the chat. The other is to turn on auto-review.

**My usage seems to be going faster than before. Could review be the reason?**
Look at whether auto-review is on. Turning it on draws down your usage faster.

**Why isn't auto-review running in my Cowork task?**
Auto-review doesn't run in Cowork. To get a review there, start a new Cowork task in the Claude desktop app, version 19.56994.0 or later, and select **Review** in the side panel after Claude has used Claude Science.

**If the Reviewer has checked an analysis, can I use it to diagnose a patient?**
No. Claude Science is meant for research and isn't intended for diagnostic or clinical use. Running the Reviewer or enabling auto-review doesn't change that purpose.